# Questions from Claude Code plugin and mod authors about version 2.1.325

All answers describe changes released in Claude Code 2.1.325 on November 13, 2026.

**Can a plugin that ships an MCP bundle live in a read-only folder?**
Yes. MCP bundles, the `.mcpb` and `.dxt` files in a plugin, used to unpack into `.mcpb-cache` inside the plugin's own folder. The release moved unpacking under the plugins directory, so read-only plugin folders load. A bundle fetched by URL downloads again one time.

**Why did the skills in my plugin's `.claude/skills` folder disappear?**
Nested skill loading changed. For a plugin passed with `--plugin-dir`, its `.claude/skills` folders no longer load when the session starts in a folder above them. Start Claude Code in the plugin folder instead.

**A link in my plugin folder seems to be ignored. How do I check it?**
Run `claude plugin validate`. The release made plugin loading skip some unsafe paths and links in a plugin's folder, and made the validate command report them.

**Do the model calls made by a mod show up in cost figures?**
They do for the two calls the release named, `$.model.complete` and `$.model.classify`. Version 2.1.325 started counting a mod's use of them in `/cost`, in `$.session.usage()`, against `--max-budget-usd`, and in the cost and token metrics. A run capped with `--max-budget-usd` therefore has those calls included in its spend.